**The Claude Security plugin said it made patches, but my code looks the same. Where did the fixes go?**

They're waiting for you in the report's `patches/` folder. The Claude Security plugin in Claude Code never applies a patch automatically, because that decision belongs to you. Every patched finding gets one `F<n>.patch` file, plus a note named `F<n>.md` beside it that explains the change. For finding `F1`, the patch is `CLAUDE-SECURITY-<timestamp>/patches/F1.patch` and the note is `F1.md`.

You have two ways to apply one. Ask Claude to apply the patch and open a pull request, or apply it yourself from your shell at the root of your repository. Read the note first, since it has the exact command.